An on-call engineer finds a strange change in a payments service and goes looking for whoever wrote it. The listed author worked with an AI assistant and remembers little of the detail.

Fiona Fung, Director of Engineering for Claude Code and Claude Cowork, said at Code w/ Claude SF 2026 that since all of the Claude Code team's pull requests (PRs) were assisted by Claude, asking "Who made this change?" was no longer sufficient. Her team's new norm for gathering context was to go a level deeper and work out what one actually needs to know. That might be who caused a regression, an expert to answer a customer question, or context on a decision. The next step is to ask Claude that question first and consider whether Claude can answer it directly, with more data and context. The on-call engineer would begin by naming the real question.